# Worked example: confirming that a gateway header leaves your machine

A team routes its Claude API traffic through a gateway that expects two extra headers, `X-Team` and `X-Environment`. The developer uses `ant`, the command-line tool for the Claude API, and wants proof that both headers go out before blaming the gateway for a rejection.

**Step 1: define the headers.** The environment variable `ANTHROPIC_CUSTOM_HEADERS` holds one `Name: value` pair per line. It needs the latest version of `ant`.

**Step 2: pick a read request and turn on tracing.** Listing agents works well. The global `--debug` flag goes directly after `ant`, ahead of the resource and the action:

```bash
ANTHROPIC_CUSTOM_HEADERS="X-Team: docs
X-Environment: staging" ant --debug beta:agents list
```

**Step 3: check the printed request.** Running a command with `--debug` is the way to learn which headers it really sends, so search the trace for `X-Team` and `X-Environment`. Two lines that the developer never typed also appear:

```text
Anthropic-Beta: managed-agents-2026-04-01
Authorization: Bearer <REDACTED>
```

The first one exists because agents are a beta resource. Commands under the `beta:` prefix attach the matching beta header automatically, and for agents its value is `managed-agents-2026-04-01`. The second one carries the API key, which `ant` masks in debug output, so the placeholder `<REDACTED>` stands where the secret would be.

**If the custom lines are absent,** check two conditions. An older `ant` release may be installed, or the target may be Claude Models on Google Cloud (Anthropic managed), where the CLI ignores `ANTHROPIC_CUSTOM_HEADERS` and custom headers are not available.

This example sets the variable for a single command. Exporting it instead would make other programs in that terminal that read it, including Claude Code and SDK-based programs, send the same headers.